`agents/setup.sh` in Anthropic's road trip planner quickstart provisions two Claude Managed Agents vault credentials, hardcoding for each the injection location that its vendor documents. `NATIONAL_PARK_SERVICE_API_KEY`, for host `developer.nps.gov`, is injected in a header (`X-Api-Key`). `WINDY_API_KEY`, for host `api.windy.com`, is injected in the JSON body (`"key": ...`). Both share one credential type and one vault but have opposite `injection_location` values, and the model never sees either key.